If you want a forecast extension whose new quarters and scenario tabs arrive as working formulas beside your original model, pay attention to where the inputs are kept. Claude writes its additions back in that form when the driver model and the previous assumptions memo are stored in a connected spreadsheet or in the working folder it has been given access to.